**Quick one: the name and link for the license on the self-hosted Claude Managed Agents server?**

The server software is licensed under the "Software License Agreement: Claude Managed Agents Server." Its text is published at https://www.anthropic.com/legal/self-hosted-managed-agents-license. This is the agreement for the server software you run when you host the Managed Agents service on your own infrastructure, whether a cloud account or an on-premise data center. That server, `cma-server`, serves the API, runs the agent loop, and stores agents, sessions, and each session's history. Access to the download itself is requested through your Anthropic account team.